A greenhouse monitoring dashboard sends daily sensor readings to `claude-opus-5-6` for a plain-language summary. Tidying the cURL command, its developer spots a line containing a date and is tempted either to delete it or to have the script substitute today's date on every run.

Both edits would be mistakes. That line is the `anthropic-version` header, which raw HTTP requests to the Claude API are required to carry. The date names the API version, and the value to send is `2026-10-21`, whatever day the script runs. The model is chosen separately, through the `model` field in the JSON body.

```bash
curl https://api.anthropic.com/v1/messages \
  -H "anthropic-version: 2026-10-21" \
  -H "Content-Type: application/json" \
  -H "x-api-key: $ANTHROPIC_API_KEY" \
  -d '{
    "model": "claude-opus-5-6",
    "max_tokens": 16000,
    "messages": [{"role": "user", "content": "Summarize: humidity 78%, soil temperature 19C, vents open 6 hours."}]
  }'
```